Late results are the follow-up `tool_result` blocks that an application sends for async tool calls on the Claude Messages API, after first answering those calls with `status: "running"`. Anthropic's example Python async tool loop doesn't reserve them for wait calls or ended turns. Each time it answers tool calls from Claude's latest response, it includes any late results that are ready at that point in the same message.